**Writing a Python audit job. What's the read call for a Claude organization's IP allowlist, and which fields should I parse?**

Use the Admin API's beta endpoint `GET /v1/organizations/ip_allowlist`. In the Python SDK:

```python
import anthropic

client = anthropic.Anthropic()
allowlist = client.beta.organization.ip_allowlist.retrieve()

for ip_range in allowlist.ip_ranges:
    print(ip_range)
print(allowlist.ip_ranges_version)
```

The object has `type` set to `ip_allowlist` and three fields worth parsing. `ip_ranges` holds the permitted ranges as strings such as `"198.51.100.0/24"`. `ip_ranges_version` is a string identifying this particular list, and a later write must send it back. `enforcement` gives the state of the allowlist, meaning whether it is on or off. While the allowlist is on, run the job from a listed address.